The operations lead at a house-moving company likes to see every outside address that a sandbox can reach written out by name. The firm's dispatch agent uses Slack and Linear, and the developer wonders whether a general on-switch is the only way to let those through.

There are two ways in Claude Managed Agents. When an environment uses `limited` networking and the agent declares MCP servers, the connectors to third-party services, the environment can set `allow_mcp_servers: true`. It can instead list the domain of each MCP server in `allowed_hosts`. Either one lets the agent reach its declared servers, and the second gives the lead a named list.

The list has to be complete: every declared server's domain belongs in it. If one is absent and `allow_mcp_servers: true` is not set, session creation fails with a 400 naming the blocked hosts.